**Filtering External Storage by user profile**

Sometimes only the External Storage tied to particular user profiles is of interest. The Claude API's beta endpoint `GET /v1/organizations/external_storage`, called List External Storage, can narrow its results to storage bound to any one of several `uprof_...` IDs. Ten entries is the ceiling, counting repeats: sending the same ID twice uses up two of the ten. This filter is optional, and its query parameter is named `user_profile_ids[]`, brackets included.